A contract negotiation simulator loads a long case file and reuses it from the prompt cache on every turn. Its developer adds a "think harder" button that bumps the request's top-level effort, and cache hits fall whenever a trainee presses it. In the Claude API, both `thinking.type` and the top-level effort are part of the prompt that gets cached, so changing either one can make the cached content stop matching. The simulator should pick both values when a session starts and keep them the same for the whole conversation. The button can stay. Per-message effort is the way to change effort partway through a conversation and keep the cache, so the button should use it and leave the top-level effort and `thinking.type` untouched.